Lucía, who leads developer tooling at a fintech startup, wants programmers working in Claude Desktop's Code tab to follow the Claude Code settings she keeps on the Claude apps gateway.

Settings under a gateway policy's `code` key apply in the Code tab, apart from some provider and model variables, when four conditions hold together:

1. The policy also has a `desktop` key. An empty `desktop: {}` counts.
2. Claude Desktop is version 2.9939.2 or later.
3. The Claude Code managed settings on the machine running the session name this gateway.
4. That machine reaches the gateway over HTTPS on a private network.

Several of her developers work over SSH. For them, the machine in conditions 3 and 4 is the remote host, so Lucía deploys managed settings there and confirms that the host has a private HTTPS route to the gateway.